**Local Test for the Hello World Zoom App**

Local Test is the fourth and last item of Marketplace configuration in the Zoom plugin's Hello World Zoom App quick start. It consists of clicking the app's name in the sidebar of the Zoom client, which opens the app. The earlier items are copying the Client ID and Secret to `.env`, filling in the Feature tab, and adding the `zoomapp:inmeeting` scope.